An accounting firm has a Legacy Zero Data Retention (ZDR) arrangement. Its admin opens the workspace behind an audit-notes tool and finds the safeguards option can't be selected.

On Claude Platform on AWS, the **Enterprise Frontier Safeguards** (EFS, beta) card is unavailable for existing workspaces on **Legacy ZDR**. The firm needs a new workspace, built in this order:

1. Add the bucket and confirm it passes **Test setup**.
2. Read the instructions for turning on EFS for a workspace.
3. Create the workspace on the Workspaces page, selecting the **Enterprise Frontier Safeguards** card and choosing the bucket under both storage settings.
4. Optionally, create and register the firm's own key, then attach it on the workspace's Data retention page.
5. Check the setup.

If the card or bucket can't be selected, or the Claude Console doesn't finish creating the workspace, the admin should contact the Anthropic account team.